Handing off daunting work that people didn't care to do was the motive for PwC's move from code analysis to proposals. Once Claude Code had proved useful for analyzing legacy systems, the question became whether Claude could produce that unwanted work as well. The answer took the form of Claude skills and Claude plugins, which a team used to begin systemizing the firm's proposals and offerings. That account comes from PwC partner Ussama Baggili, head of legacy and mainframe modernization, speaking in Anthropic's customer Q&A about the professional services firm.